**Q: Is there a shortcut to skip to the previous turn in Claude Code, so I don't have to listen through the whole transcript?**

In many terminals, yes. Claude Code emits OSC 133 markers, which are shell-integration markers, at turn boundaries, so your terminal's jump-to-previous-prompt key moves between turns. The key depends on the terminal:

- iTerm2 uses Cmd+Shift+Up.
- The VS Code terminal uses Ctrl+Up on Windows and Cmd+Up on macOS.
- Windows Terminal has no key by default, so bind the `scrollToMark` action in its settings.
- For Kitty and Ghostty, look up the jump-to-prompt key in the terminal's own documentation.

macOS Terminal doesn't act on the markers, and Claude Code doesn't emit them in WezTerm. Search the scrollback for `you:`, screen reader mode's label for your messages, in those two.